`param.Opt[T]` properties and required properties are written differently inside an Anthropic Go SDK request struct. The optional kind is set through a constructor, for example `anthropic.String(string)` or `anthropic.Int(int64)`. The required kind takes a bare Go value. Any non-required field missing from the literal is not serialized. `ExampleParams` and `Point` below are illustrative types.

```go
p := anthropic.ExampleParams{
	ID:   "id_xxx",                // required
	Name: anthropic.String("..."), // optional
	Point: anthropic.Point{
		X: 0,                // required, serializes as 0
		Y: anthropic.Int(1), // optional, serializes as 1
	},
}
```